The `biopython` (Bio.Entrez) skill is one of the multi-database Python toolkits that Claude Science, Anthropic's agentic research app, can load. Its coverage is all NCBI Entrez databases: PubMed, Gene, Nucleotide, Protein, SRA, Taxonomy, Assembly, and BioProject. It is intended for anything that lives behind NCBI E-utilities and is not covered by a more specific skill in the Claude Science catalog.